**Q: Apart from contracts and intake, what else is in the SpotDraft toolset for Claude? I mostly care about who we're contracting with and our templates.**

Both are covered. For counterparties, the other parties to your contracts, the SpotDraft plugin in the Claude marketplace lists `get_counter_parties` and `get_counter_party_details`. The tool names spell the word with an underscore, as `counter_party` and `counter_parties`. For templates there are three tools: `get_templates`, `get_template_details` and `get_template_metadata`. These match the listing's statement that Claude can look up counterparties and templates. Two further tools are listed outside those groups, `get_key_pointers` and `get_analytics_catalog`. The `get_key_pointers` tool appears as its own entry, separate from `get_contract_key_pointers`.